**Q: Full list of the consumer apps Claude can connect to from the "everyday apps" changelog entry?**

Anthropic's Claude changelog entry "Fifteen everyday apps now connect to Claude" lists these fifteen services, each reachable through a Claude connector (a link you set up between Claude and an outside app): AllTrails, Audible, Booking.com, Instacart, Intuit Credit Karma, Intuit TurboTax, Resy, Spotify, StubHub, Taskrabbit, Thumbtack, Tripadvisor, Uber, Uber Eats, and Viator. Two of them are Intuit products, Credit Karma and TurboTax. Uber and Uber Eats appear as separate entries in the list, and each counts toward the total of fifteen.